Reviewing a pull request for a subtitle-translation pipeline, a senior engineer wants to know which lines of the identity server's config matter for calling the Claude API with workload tokens. The pipeline uses SPIRE, and Workload Identity Federation lets it exchange a JWT-SVID (SPIRE's signed JSON Web Token) at Anthropic's token-exchange endpoint.

Three settings in SPIRE Server's `server.conf` are relevant. This excerpt is not a complete deployment config:

```text
server {
    trust_domain         = "prod.example.com"
    jwt_issuer           = "https://oidc-discovery.prod.example.com"
    default_jwt_svid_ttl = "5m"
    # ...
}
```

The reviewer should confirm that `jwt_issuer` is present and holds the public URL of the OIDC Discovery Provider, the helper that publishes the trust domain's signing keys. Its value becomes the `iss` claim, which Anthropic requires. `trust_domain` scopes each token's subject, and `default_jwt_svid_ttl` sets the default token lifetime.